ID pattern matching is a protective layer in the Managed Agents MCP server (TypeScript) from anthropics/claude-quickstarts. Before any ID reaches the API, the server matches it against these shapes:

```
agent_…
sesn_…
sevt_…
```

The caller of the server's tools is a model, so this step ensures a model-supplied string never becomes a URL path segment unchecked. It works independently of the `ALLOWED_AGENT_IDS` allowlist, the setting that limits which agents callers can reach.